**Which scope does a Compliance Access Key need to fetch a flagged message? Our company has a parent organization with several organizations beneath it, if that matters.**

It does matter. To call `GET /v1/compliance/review/items/{item_id}`, the Get Review Item endpoint in the Claude API's beta Compliance API, a Compliance Access Key needs the `read:compliance_review_items` scope. Your setup gives you two alternatives: a key that belongs to a parent organization, or to an organization under a parent, can use `read:compliance_user_data` or `read:org_audit` in its place. If one of your keys already has either of those scopes, it meets the scope requirement. Keys outside a parent arrangement need `read:compliance_review_items`.